**Must we rename our SPIFFE trust domain to match the new discovery hostname before federating with Anthropic?**

No rename is needed. In Workload Identity Federation for the Claude API, the trust domain and the issuer URL do separate jobs and don't have to share a hostname. The trust domain scopes the `sub` claim of a JWT-SVID (the signed token SPIRE issues to a workload), so SPIFFE IDs begin with `spiffe://prod.example.com`. The issuer URL is the place Anthropic goes to fetch signing keys. This excerpt from SPIRE Server's `server.conf` is valid with two different names:

```text
server {
    trust_domain = "prod.example.com"
    jwt_issuer   = "https://oidc-discovery.prod.example.com"
    # ...
}
```

What `jwt_issuer` must match is the OIDC Discovery Provider's public URL.